**Workspace trust and `--add-dir` in Claude Code**

`claude --add-dir` and the `/add-dir` command both add a folder that Claude can access. In an interactive terminal session, if the folder is one that your workspace trust doesn't cover, Claude Code asks you to trust it before going ahead. This check requires Claude Code v2.1.326 or later.